**How long does Claude Code wait for a slow local MCP server to connect?**

*My local MCP server boots slowly. I remember the cutoff being 30 seconds.*

Thirty seconds was the older limit. Claude Code 2.1.359 (January 5, 2027) doubled it, giving slow local MCP (Model Context Protocol) servers 60 seconds to connect at startup. Two cases fall outside the longer window. The first is when you set `MCP_TIMEOUT` yourself. The second is when you pass `--mcp-config` in `-p` runs or SDK runs. If your server still fails to connect in time on 2.1.359, check whether `MCP_TIMEOUT` is set and whether the run is a `-p` or SDK run that passes `--mcp-config`.